Saving the lead agent for a board-game publisher's rules checker fails with a 400 validation error. The only change was adding a proofreading helper that another developer had set up months earlier with default model settings.

The cause is the inference geography. In Claude Managed Agents (beta), an agent can pin one with `model.inference_geo`, and the pins must be uniform across a team. The coordinator (the agent that delegates) and every member of its roster (the agents it delegates to) must all have the same value, or all have none. A pinned coordinator can roster only agents pinned to that value, and an unpinned coordinator only unpinned agents.

Here the lead agent and its first helper are pinned, while the proofreader is unset. Giving the proofreader the same `model.inference_geo` value, or removing the pin from all three, makes the roster valid. The check runs when the agent is saved.